Feeding Claude activity into a security information and event management system (SIEM) takes planning before any code is written. The team settles on a feed-consumption pattern, works out SIEM correlation, and picks a retention approach. It can also arrange for changes on the Security posture page to reach the SIEM and its other security tools. The events and the Security posture changes both come through Anthropic's Compliance API.